**Q: Firms define free cash flow and margins in different ways. How does the initiating-coverage skill calculate them for its charts?**

Task 4 (Chart Generation) of the initiating-coverage skill, in the equity-research plugin of anthropics/financial-services, uses three simple formulas on the Task 2 financial model. Gross margin, shown in chart_10, is Gross Profit / Revenue from the Income Statement tab. EBITDA margin, shown in chart_11, is EBITDA / Revenue from that same tab, with EBITDA meaning earnings before interest, taxes, depreciation and amortization. Free cash flow, shown in chart_12, comes from the Cash Flow Statement tab and is CFO minus CapEx, that is, cash flow from operations less capital expenditures.